# Worked example: joining a Claude Team organization with an existing Pro account

Priya has a Claude Pro account under her work email address. Her company invites that same address to its Claude Team plan organization. Because this is a Team plan, she is prompted about her personal account when she accepts the invite.

Her options would be identical with a Free, Max or Ultra account on the same email address:

- **Keep both accounts.** The personal account stays active, and she moves between it and the organization account from the account menu.
- **Use the organization only.** She picks "Bring what you can" or "Start fresh," where nothing moves. Either way, the personal account then closes and will be deleted, per Anthropic's data retention practices.

Priya has custom skills and several connected apps in her Pro account. "Bring what you can" would not carry them over: custom skills, Claude Docs and connected apps are examples of what doesn't move. She keeps both accounts for now.

A month later she decides to use only the organization. On Team and Enterprise plans alike, the migration can be started from Settings > Account at any time after joining. It should begin from the organization account, and Priya is signed in to her personal one. She clicks her initials in the lower left corner, switches to the organization account, and opens Settings > Account there.

Her colleague Tom signs up new with an address on the same domain. Two discoverable organizations, meaning organizations that allow themselves to be found at sign-up, share that domain, so Tom sees both and chooses one. A person can be a member of multiple Team or Enterprise organizations at once.